**Q: I never marked any thinking blocks for caching, yet they seem to be counted in the input that Claude reads from cache. How did they get in there?**

A: They were cached along with the content around them. The Claude API doesn't let you cache a thinking block directly with `cache_control`, but that restriction applies only to marking the block itself. Thinking blocks that appear in previous assistant turns can be cached alongside other content in the conversation. Once cached that way, they count as input tokens when they are read from the cache. So include earlier thinking in your input token estimates, even though none of those blocks carries a `cache_control` marker of its own.